A per-message `output_config` changes effort, the level of token spending, in the middle of a conversation and leaves the prompt cache intact. Claude Fable 5.1 and Claude Opus 5.5 both support this. Claude Opus 5 supports it as well, on supported platforms. One restriction applies to Claude Opus 5: a per-message effort change returns a 400 error if the request also has `thinking: {"type": "disabled"}`, so omit that field or use `thinking: {"type": "adaptive"}`.